`state` validation and the token persistence path are the two places that the Zoom plugin's Team Chat runbook, in anthropics/knowledge-work-plugins, says to focus on when the user OAuth callback returns but the token is missing. In the runbook's in-app flow, `state` is the value included in the authorize URL and validated at the callback, and the persistence path is how the token reaches the storage that the UI expects.